Structured Outputs gives Claude API developers schema enforcement, and the request for it goes through `output_config.format`. A grammar is involved in the enforcement: it is compiled, and it is cached. Someone learning this advanced feature should know three things about it, which are how `output_config.format` is used, how the schema is enforced, and that grammar compilation and caching take place.